**Three product-management agents compared**

Jess Yan, product manager for Claude Managed Agents, gives three examples of agents she built on the product. Managed Agents, in beta at the time of her article "Product development in the agentic era," is a suite of composable APIs with which cloud-hosted agents are built and deployed at scale. Her three agents differ in what they are given and in what they produce.

| Agent | What it is given | What it does |
|---|---|---|
| Adoption analytics | Persistent access to internal databases, skills for understanding the data schemas, memory of prior runs | Runs queries to surface interesting outliers and patterns |
| Developer sentiment monitoring | The pre-built web search tool, guidance on focus areas, a specific list of domains | Scans for the latest developer feedback and reports common themes |
| Demo building | Demo GitHub repos, branding assets, an event deck | Turns prebuilt templates into a polished demo for the relevant audience |

Each agent has a distinguishing trait. For the adoption analytics agent it is continuity: with memory of earlier runs, it can build on prior findings and, in Yan's words, "continuously advance its perspective." The sentiment agent is shaped by volume. Since there is so much content to analyze, it fans the research out to multiple agents in parallel, waits for their results and synthesizes the findings. Tailoring defines the demo agent, whose output is fitted to an audience such as a conference or a customer meeting.